**One set of arguments for tokens and for spend (Python)**

A dashboard that shows tokens beside cost can define its range and grouping once, because the cost endpoint of Claude's beta Usage and Cost Analytics API takes the filters, dimensions, and time buckets that the usage endpoint does.

```python
client = anthropic.Anthropic()

query = dict(
    starting_at="2026-09-01T00:00:00Z",
    ending_at="2026-10-01T00:00:00Z",
    group_by=["model"],
)

for row in client.beta.organization.analytics.usage.list(**query):
    print(row.group.model, row.usage.total_tokens)

for row in client.beta.organization.analytics.cost.list(**query):
    print(row.group.model, row.cost.amount)
```

The metrics object changes from `row.usage` to `row.cost`, while `row.group` stays put. Underneath are `GET /v1/organizations/analytics/usage` and `GET /v1/organizations/analytics/cost`.